**I'm new to this. What do I need before the Dragonboat plugin for Claude will work, and where does it connect?**

You need a Dragonboat account, and that account must have MCP enabled. The marketplace listing states the condition plainly: "Requires a Dragonboat account with MCP enabled." An account on which MCP has not been enabled does not meet the requirement. Access is through an address specific to your account, in this form:

```
<your-account>.dragonboat.io/mcp
```

Replace `<your-account>` with your own Dragonboat account. The address ends in the `/mcp` path on your account's dragonboat.io subdomain.